Three random strings sit in the configuration file of a pub-quiz hosting site, generated on deployment day and reused whenever a player logs in with a Claude account.

Sign in with Claude, currently a Beta Service that can change, needs all three to be new for every sign-in. The back end creates them on each button click and stores them with that player's browser session. In Python:

```python
import secrets

state = secrets.token_urlsafe(32)
nonce = secrets.token_urlsafe(32)
code_verifier = secrets.token_urlsafe(64)
```

Each value is used at a different moment. `state` is checked when the callback from `auth.claude.com` arrives (Step 2 of the flow). The PKCE (Proof Key for Code Exchange) code verifier is sent when the back end exchanges the one-time code for an ID token (Step 3). `nonce` is checked while that ID token is validated (Step 4).